Release notes are due for a podcast show-notes generator that runs on the Claude API. The developer made a change to get notes back to producers sooner, and her draft line reads: "Free, safe speed boost." She has timed the change on one request and has run no quality tests.

Both adjectives are a failure mode in Claude API latency work. No change is free, safe or unable to alter answers until the project's eval, its scored set of test tasks, says so. A timing reveals nothing about quality.

The accurate phrase is "least likely to change the answers", followed by what would check it. Her revised line might read: "Of the options considered, this is the least likely to change the answers. Running the current and changed setups on the same eval episodes, in the same run, would check that. Status: quality not checked."